**Q: Am I right that data-consolidate looks at export dates before it looks at part number formatting?**

Yes. The data-consolidate skill in Anthropic's Claude for Manufacturing plugin checks Class 7, the date-window mismatch, before it reports any other class of join failure. A date-window mismatch occurs when two exports cover different periods, so records from the non-overlapping days have no possible partner. Such a gap creates apparent mismatches across every key at once, and it explains most large mismatch counts. Reporting format drift or orphan records on top of an unnoticed gap sends someone chasing problems that do not exist. The skill's order of work is window overlap first, then key shape, then genuine one-sided records.